Signature of a vendor AI agreement carries legal consequences, so a user whose Role is Non-lawyer must give an explicit yes to the question of attorney review before Claude moves on to recommend signing the version to be executed. Claude learns the Role from `## Who's using this` in the plugin's CLAUDE.md file. Drafting a review or redlines for an attorney to consider needs no such confirmation. This gate is part of `/vendor-ai-review`, a skill of the ai-governance-legal plugin in anthropics/claude-for-legal.